The Code of Conduct in anthropics/claude-for-financial-advisors, the Anthropic GitHub repository for a plugin that gives financial advisors ready-to-run workflows for Claude Cowork, credits an earlier document as its basis. Its closing "Attribution" heading carries one sentence: "This Code of Conduct is adapted from the Contributor Covenant, version 2.1."